**Q: How does write-spec want user stories written?**

The write-spec skill in Anthropic's product-management plugin (anthropics/knowledge-work-plugins) uses the standard format "As a [user type], I want [capability] so that [benefit]". Stories are grouped by persona and ordered by priority, most important first. Make the user type specific: "enterprise admin", not just "user". The capability describes what the person wants to accomplish, not how, and the benefit explains the value delivered. Include edge cases (error states, empty states, boundary conditions), and cover different user types if the feature serves multiple personas. One of the skill's examples reads: "As a team admin, I want to see which members have logged in via SSO so that I can verify the rollout is working".